Clearing Qodo feedback on a pull request starts from a branch that has an open pull request. From there, saying `resolve pr`, `qodo fix`, or `fix qodo issues` brings up a display of the outstanding issues, followed by a choice of manual review or auto-fix mode. This resolver is part of the Qodo Skills plugin, which links Claude Code with the Qodo platform.